Halfway through a long chat about a heist plot, a screenwriting assistant had one turn refused by `claude-opus-5-5`. The app's own retry code got an answer from `claude-opus-4-8`. Now the developer has to decide where the writer's next message goes: back to the first model, or on to the one that answered?

In Anthropic's do-it-yourself pattern for the Claude API, the conversation stays on the second model. The example "Retrying a refused request on another model" has three steps: detect the refusal in your code, send the request to a second model, and keep the conversation there. With the Python SDK, that means storing a model per conversation and updating it after the retry.

```python
# After the retry on the second model
conversation_model = "claude-opus-4-8"

response = client.beta.messages.create(
    model=conversation_model,
    max_tokens=1024,
    messages=messages,  # the chat so far, plus the new message
)
```

Here `client` is an `Anthropic` client.